**Q: My understanding is that entries in anthropics/claude-code-playground can only name models that the public can already use, and that internal links are off limits. Have I got that right?**

That is right. The `CLAUDE.md` of anthropics/claude-code-playground, the Anthropic DevRel team's repository of Claude Code setups, skills and demos, permits references to publicly available models only, and those models must be called by their public names. The same rule lists seven things that must never be added: internal codenames, go-links, internal hostnames, Slack links, internal document links, customer data and internal metrics. A publicly available model therefore still cannot be referred to by an internal codename.